An IT specialist at a games studio maintains a wiki page that tells each new hire how to hook the studio's bug tracker up to Claude by hand. Half of them get it wrong.

With Claude Desktop on 3P (third-party mode), the studio can push the connection itself using `managedMcpServers`, an array of objects called "Managed MCP servers" and available since version 1.2581.0. Its entries are MCP servers delivered by the organization, either remote (HTTP/SSE) or local (a stdio command). Each entry requires a unique `name`. An entry's `toolPolicy` sets approval by tool name, with the values `allow`, `ask`, or `blocked`. For a tracker whose tool names begin with `read_` and `delete_`, that part of the entry could be:

```json
"toolPolicy": {
  "read_*": "allow",
  "delete_*": "blocked"
}
```